**What happens in Claude Code when the Read tool is pointed at a file too big to read whole?**

Since version 2.1.145, it returns part of the file. When a whole-file read exceeds the token limit, the Read tool gives back a truncated first page along with a "PARTIAL view" notice. Before that release the same situation produced a hard error. So if you see "PARTIAL view" in a Read result, it means the file went over the token limit and what came back is only its truncated first page, with the rest of the file left out.